Before letting an AI agent near his on-call rotation, a skeptical engineering manager at a shipping marketplace wants to design a fair trial. How long should it last, and what should the agent be allowed to touch?

Carvana's wholesale platform team ran such a test with Claude Tag, as told in Anthropic's case study. Claude Tag spent two weeks in the team's intake and alert Slack channels with read-only access to the resources an on-call engineer would typically consult, including work tickets, build history, and code. According to the case study, across five cases Claude Tag traced the initial report to its underlying cause and identified the relevant code rather than restating the symptom. Each case ended with a ticket filed, a pull request offered, or a fix deliberately not made.